Streaming a sampling result in the Model Context Protocol (MCP), meaning the model output a server requests through its client, would call for new delta types for results, comparable to those in the streaming interfaces of inference APIs such as the Claude API and OpenAI API. One suggested approach used notifications with a payload and perhaps a dedicated method. SEP-1577 (created 2025-09-30) offered this only as a follow-up beyond its own scope, and the name it gave the possible method was `sampling/createMessageStreamed`.